An engineering director at a logistics company has rolled out an AI coding tool to several hundred developers. Most of them open it regularly, but she cannot tell whether the way her teams build software has changed at all. She wants an example of a large organization that tells those two outcomes apart.

Netflix is one such example, according to the description of the Code with Claude session "The AI-native engineer: How Netflix moves engineers up the Claude Code maturity ladder." The description says that Netflix scales Claude Code across 3,000+ developers and does so with a maturity model, a ladder that engineers move up. That model separates "uses AI" from "productively changes how software gets built."

Those two phrases match the director's problem directly. Her usage figures speak to the first category, while the change she is looking for belongs to the second, and Netflix's model treats them as separate things.